`for f in client.files.list():` is the entire setup for an inventory of Claude Files API files in Python. Each `f` carries an `id`, a `filename` and a `size_bytes` value, which one f-string can print per line. The Anthropic Python SDK auto-paginates while the loop runs, so the script contains no paging logic of its own.

```python
import anthropic

client = anthropic.Anthropic()

for f in client.files.list():
    print(f"{f.id}: {f.filename} ({f.size_bytes} bytes)")
```

Listing is a free file operation. Avoid adding `.data` to the call, since that returns the first page only.